When an oncall question concerns traffic, bandwidth, saturation or cost at a boundary, it calls for a picture of flow in versus flow out. The boundary might be a load balancer, a third-party API, a cluster edge or a region pair. For this case, the charts reference of claude-tag-oncall, a plugin in the anthropics/claude-tag-plugins repository, defines a shape named the ingress/egress graph.